A platform lead wants to know how much error data each of his projects sent to Sentry per day. His first request listed only a time range and left out two mandatory parameters. The Sentry API reference in the sentry-api skill of Anthropic's claude-tag-plugins repository marks both `groupBy` and `field` as required on `stats_v2/`:

```
GET /api/0/organizations/{org}/stats_v2/?groupBy=project&field=sum(quantity)&category=error&interval=1d&statsPeriod=14d
```

`groupBy` is repeatable and takes `project`, `outcome`, `reason` or `category`. `field` is `sum(quantity)` or `sum(times_seen)`. Optional `interval` is `1h` or `1d`, and `category` can be `error`, `transaction`, `attachment`, `replay`, `profile` or `monitor`. The older `GET /api/0/projects/{org}/{project}/stats/` also gives project event counts, but it is the legacy endpoint.